A request to Claude in Microsoft Foundry can say `model="claude-opus-5-6"` when the Claude Opus 5.6 deployment kept its default name, because that default is the model ID. Had the deployment been created as `my-claude-deployment`, the request would say `model="my-claude-deployment"` instead. In both cases the `model` value is the deployment name. Settle on it while configuring the deployment, since Foundry doesn't allow renaming once the deployment exists.